A freelance developer already pays for a Claude Max plan. She now wants to prototype a tool that drafts show notes for podcast episodes, calling the Claude API from her own code, and she is about to pay for a balance to run her first tests.

She should check her plan first. Claude Max, Ultra, and Team plans include monthly API credits, and a subscriber can claim them to get started with the Claude API instead of buying credits. The credits come from the plan, since a new API account includes no free credits and the API has no free tier. Her step is to claim the monthly API credits that Max includes. A developer without one of those three plans can buy credits on the Claude Console's Billing page, `platform.claude.com/spending/billing`, with a $5 USD minimum.